**Q: I want to show a diff in my UI after each edit. Do I have to compute it myself from the old and new text?**

You don't. The `Edit` tool's output in the Python Claude Agent SDK already carries `structuredPatch`, a list of diff hunks describing the change. A hunk is one block of the diff, and each has five keys: the integers `oldStart`, `oldLines`, `newStart` and `newLines`, plus `lines`, a list of strings.

Given the Edit output as a dict, this function prints every hunk:

```python
def print_hunks(output: dict) -> None:
    for hunk in output["structuredPatch"]:
        print(f"@@ -{hunk['oldStart']},{hunk['oldLines']} "
              f"+{hunk['newStart']},{hunk['newLines']} @@")
        for line in hunk["lines"]:
            print(line)
```